A laundromat chain's operations bot reaches Claude through Claude Platform on AWS. Each morning it asks about 120 machines separately, and the replies crowd the conversation. The developer wants only the broken machines reported, and a colleague suggests trying a Claude Mythos model.

Programmatic tool calling fixes the crowding: Claude writes code that calls the machine-status tool in a code execution container and filters the results before they reach the context window. It requires code execution tool version `code_execution_20260120` or later on the Messages API.

The colleague's suggestion doesn't fit this platform, since Claude Platform on AWS lists no Claude Mythos model for the feature. The choice there is among Claude Fable (5.2, 5.1, 5), Claude Opus (5.6, 5.5, 5, 4.8, 4.7, 4.6, 4.5), Claude Sonnet (5.6, 5.5, 5, 4.6), and Claude Haiku 5.5.